The on-call channel at a warehouse robotics company gets Claude organization events from a service that re-downloads the whole past hour every minute and discards what it has seen. It is wasteful, and the service already has a database table it could use.

Cursor-driven incremental reads of the Compliance API's Activity Feed suit this better than time-window polling. Choose them when three things hold: you want the lowest latency between an activity occurring and its ingestion, you want to avoid re-reading pages already drained, and you have a durable place to persist a cursor (an opaque position marker) between runs.

```text
cursor = stored_cursor
loop:
  page = GET /v1/compliance/activities?before_id={cursor}&limit=5000
  store(page.data)
  if page.first_id is not null:
    cursor = page.first_id
  if not page.has_more: break
persist(cursor)
```

Persist the cursor only after `has_more` is `false`; until then, newer pages remain unread. Activities can still take up to 1 minute to become queryable, and Security posture activities can take longer.